Whether members' feedback reaches Anthropic is a choice that a Claude Enterprise administrator makes in the user feedback settings. Giving the organization the desktop agent mode, in which Claude creates files, runs code, and automates workflows, means enabling and configuring Cowork. To manage the features that generate visuals, the administrator uses the visual and interactive content controls.